**Fetching the next batch of roles**

When a list of an organization's roles continues past the first response of the Claude Compliance API, the client takes the string from that response's `next_page` field and sends it back unchanged in a new request to `GET /v1/compliance/organizations/{org_uuid}/roles`. Decoding the string or reading meaning into it is a mistake, because its format can change with no notice. On the List Compliance Roles endpoint, the optional query parameter that carries this token is `page`.